A QA tester checks why plugins from one catalog stopped working in Claude Code. The line says the marketplace, the catalog Claude Code installs plugins from, `is added but ignored`, but where she expected an explanation it has only `(see the debug log)`. She plans to delete it and add it back unchanged.

Only the first half of that plan works. When `(see the debug log)` stands in place of a reason, Claude Code is refusing the marketplace's name, for example because it is another spelling of a name reserved for official Anthropic marketplaces. The debug log names the entry concerned.

She should remove the marketplace, using the command printed after `Remove it:` when the line gives one. Adding it again under the same name is refused again.